**Three minutes to finish browser authentication during a credential refresh**

Three minutes is the limit for completing authentication once Claude Code starts its GCP credential refresh command for Google Cloud's Agent Platform, formerly Vertex AI; after that the command times out. Output from the command is visible to you, yet Claude Code has no way to pass it interactive input. Flows that print a URL and let you authenticate in a browser therefore fit best. These limits apply to whatever command you put in the `gcpAuthRefresh` setting.